Self-hosted sandboxes move tool execution for Claude Managed Agents (beta) into infrastructure or a VPC that you operate. The setup combines this config with `ANTHROPIC_ENVIRONMENT_KEY`:

```
config:{type:"self_hosted"}
```

A worker is then started either with `EnvironmentWorker.run()` in the SDK or with `ant beta:worker poll` from the `ant` CLI. Memory stores remain usable in this setup, because the SDK worker syncs a local copy of them.